"Shouldn't the bigger number be the outer limit?" asks a volunteer maintaining an astronomy club's observation-log agent. The Python config for Claude Opus 5.6 allows 128,000 tokens for a response but only 64,000 for the job, and it looks backwards to him.

The Claude API accepts this pairing, and it accepts the reverse too:

```python
max_tokens = 128000
output_config = {"task_budget": {"type": "tokens", "total": 64000}}
```

The two values measure different things and are enforced differently. `max_tokens` is a hard limit on the tokens generated in one request. `task_budget` is an advisory target for the entire agentic loop, which may span many requests and counts thinking, tool calls, tool results and output. Since they are independent, neither has to be at or below the other.

Task budgets are in beta on the Messages API and require the `task-budgets-2026-03-13` beta header.